**Questions and answers: is INC-2035 in anthropics/oncall-kit a real incident?**

*Does INC-2035 record an outage that actually happened?*
No. The file `test-fixtures/corpus/threads/INC-2035.md` in the GitHub repository anthropics/oncall-kit marks itself "FICTIONAL — test fixture" in its title line. The responder named Mel Ortiz, the date 2026-07-02 and the `runner-orphans` alert are sample data and should not be cited as evidence about a real team or system.

*What does the file contain?*
It is a made-up chat thread that follows one incident from start to finish. A bot raises an alert, a responder investigates, names a root cause ("orphaned agents accumulating"), applies a fix and then resolves the incident once metrics return to baseline.

*What is the repository that it belongs to?*
The On-Call Kit is Anthropic's reference implementation for a CI on-call with Claude, and its README notes that it is not maintained and does not accept contributions. In the loop that the README describes, Claude investigates when an alert fires and posts a first-pass diagnosis with a link behind every claim. A human decides what to do, and Claude then watches the fix land and writes down what was learned.

*Does Claude speak in the fixture thread?*
It does not. The only voices in INC-2035 are alerts-bot and the fictional Mel Ortiz.

*Where do a team's own playbooks come from?*
The README says that the kit's guided setup drafts playbooks from the team's own incident history, reading past incidents such as alert threads. INC-2035 is an invented thread kept under `test-fixtures` and belongs to no team's actual history.